Quizlet is a plugin listed in the Claude marketplace under the tagline "Flashcards, instantly". Its listing describes it as a way to turn any prompt, file or set of notes into flashcards right inside Claude. The user's part, as the listing presents it, is a single request: "Ask for a flashcard set on any topic and Quizlet handles the rest." The listing page carries an "Add to Claude" link.